Delivery Hero and Shopify were among the Claude on Google Cloud customers whose Claude Code results Anthropic reported in an article dated October 27, 2026. At Delivery Hero, a team overhauled a design system across 100 UI components, and Claude Code did in minutes what would normally take a week of an engineer's time. At Shopify, the article said, engineers built faster with Claude Code, and non-engineers built internal tools in minutes instead of days.